Kenji's nightly job fetches an eligibility list file over a network link that sometimes drops. His only safeguard so far is checking that the saved file is not empty, which would miss a copy cut off halfway.

For files fetched with the Claude API's Download Eligibility List endpoint (`GET /v1/user_profiles/eligibility_lists/{eligibility_list_id}/content`), there is a defined check. Each version of a list has two values that describe its file: `file.size_bytes` and `file.sha256`. Kenji's job should measure the length of its copy and compare it with `file.size_bytes`, then compute the copy's SHA-256 hash and compare it with `file.sha256`. A difference in either one means the job should download the file again; both need to match.

The endpoint is in beta, requiring `platform-efs-attestation-2026-11-05` in the `anthropic-beta` header, and is callable only by platforms that Anthropic has approved for it.